A law school tutor already has a teaching scenario about responsible decisions on AI use, developed in conversation with an AI partner. She now wants a follow-up lesson in which students see their back-and-forth with AI improve, and she needs concrete planning steps.

The "Creating Your Loop Scenario" exercise in Claude Academy's Teaching AI Fluency course lists three. Continuing her Exercise 2 conversation, she would:

1. Discuss with the AI the need to shift from the Delegation-Diligence loop (strategic direction) to the Description-Discernment loop (iterative interaction).
2. Work with the AI to create elements that help students explore how Product, Process, and Performance descriptions evolve through Discernment and iteration. Product is what is created, Process is how it is approached, and Performance is how human and AI interact.
3. Plan how students will document the evolution of their shared context with AI.